Lint rules specific to React and to React DOM are an optional extra for the `frontend-scaffold-template` in anthropics/riv2025-long-horizon-coding-agent-demo, Anthropic's archived AWS re:Invent 2025 demo. Its README enables them with two entries in the `extends` array of `eslint.config.js`, the first for React and the second for React DOM:

```js
extends: [
  reactX.configs['recommended-typescript'],
  reactDom.configs.recommended,
],
```

Those two names come from imports at the top of the file, once the packages `eslint-plugin-react-x` and `eslint-plugin-react-dom` are installed:

```js
import reactX from 'eslint-plugin-react-x'
import reactDom from 'eslint-plugin-react-dom'
```